# Review comments: evaluation plan for a Claude Messages API agent

**The plan under review**

> 1. Change the model ID in our config from Claude Opus 5 to Claude Opus 5.5.
> 2. Leave `effort` unset, so it behaves as before.
> 3. In one long session, switch top-level effort between `low`, `medium` and `high` and log the cost.
> 4. Meanwhile, start building a two-model setup to cut spend.

**On item 1.** An ID-only change can cause errors. Please go through the migration guide for Claude Opus 5.5 first.

**On item 2.** Unset does not mean unchanged. The `effort` parameter controls how much the model thinks, calls tools and verifies its own work, and its Messages API default varies by model: Claude Opus 5.5 defaults to `medium`, while Claude Sonnet 5.5 and Claude Fable 5.2 default to `high`. Claude Opus 5 defaulted to `high` in Anthropic's upgrade comparison, so this switch moves the level. How much a model thinks at a given level can differ between models as well, so the new model needs a sweep of its own.

**On item 3.** Give each effort level its own session. A mid-session change to top-level effort invalidates the prompt cache, and that distorts the comparison the test is meant to produce.

**On item 4.** Hold this until the sweep is finished. Run two or three effort levels over a sample of our real traffic and plot accuracy against cost. That curve is the baseline a multimodel design has to beat. Reduced effort usually lowers cost per task and often shortens run time, but the accuracy given up depends on the task and the model, so we cannot judge a second model without these numbers.

**Status:** changes requested.